A tester at an appliance repair company files a question for the mobile team: when a customer leaves a video support session, which call should the developers study for getting that customer back in from a link? The company's iPhone app uses Zoom Contact Center.

The iOS reference map in the partner-built Zoom plugin for Claude, in Anthropic's knowledge-work-plugins repository, lists one key method under Video for the Zoom Contact Center iOS SDK:

```
handleRejoinVideoOpenURL:item:videoDelegate:complete:
```

Its name refers to rejoining video and to opening a URL, and it has four colon-terminated parts: `handleRejoinVideoOpenURL:`, `item:`, `videoDelegate:` and `complete:`. The map gives the name without describing the arguments. A developer answering the tester therefore searches for it in the map's primary references, which are Zoom's online iOS documentation and the SDK headers packaged in the iOS SDK zip.